**What does the Whatagraph Marketing plugin for Claude actually do? I run ads for a few clients and keep seeing it in the marketplace.**

Whatagraph Marketing is a plugin listed in the Claude marketplace that provides marketing playbooks built on your own Whatagraph data. It works across Google Ads, Meta, GA4, LinkedIn, TikTok and other platforms. According to its listing, the plugin covers daily checks, budget pacing, weekly reports, tracking checks, a sweep across every client, live shareable reports, scheduled checks and approved campaign edits. That last item means its scope goes past reading results: the listing describes campaign edits, and it describes them as approved ones.